A site reliability engineer is paged at night and has to open one tool for logs, another for errors and a third for metrics before she understands what broke. She wants the information gathered for her.

According to Anthropic's customer story, Ramp, a financial operations platform, was building specialized incident management tools for this purpose by connecting Claude Code to its observability stack, such as Datadog and Sentry. The connection runs through Model Context Protocol (MCP) servers, which Claude Code integrates with to reach those systems. When an incident occurs, Claude Code autonomously aggregates logs, error reports and system metrics, giving engineers consolidated, relevant information quickly. The story described these tools as being built at the time, so they represent Ramp's work in progress on AI-powered incident response.